**Spend, budget and rate tools in the Brightflag plugin for Claude**

The Brightflag plugin for Claude, which connects Claude to the Brightflag Enterprise Legal Management platform, provides five tools for spend, budgets and rates. Its Claude marketplace listing names them as follows:

```
get_matter_spend_and_budget
get_spend_configuration
get_spend_overview
search_cost_center_budgets
search_timekeeper_rates
```

The word "spend" appears in the three `get_` names. One `search_` tool is named for cost center budgets and the other for timekeeper rates.